**Q: Does Anthropic's suggested system prompt for the advisor already cover the planning tool I built for my agent?**

It doesn't mention your tool, so that part is yours to write. The suggested prompt for Claude's advisor tool (beta) reinforces calling the higher-intelligence advisor model early. If your agent also exposes a planner-like tool, a todo list for example, prompt the executor model to call the advisor before that tool, so the advisor's plan funnels into it.

Add a funnel-in sentence that points at whichever planner tools you expose. For a todo list it might read:

```text
Call advisor before you use the todo list tool, and build the list from the advisor's plan.
```

Place it after the suggested blocks, which precede other sentences about the advisor.